Dispatchers at a locksmith firm use a Claude API job-note writer unevenly, with pauses of every length between calls. The developer suspects that cached prompts expire during some pauses and wonders whether keeping them alive longer would help. He has request timestamps and no usage data.

A simulation on those timestamps sizes the lever. The TTL walk counts a hit whenever the gap to the previous request is <= the cache's time-to-live (TTL), since reads refresh the entry. He runs it once for each cache TTL that his platform offers:

```python
ts = sorted(timestamps)
gaps = [cur - prev for prev, cur in zip(ts, ts[1:])]
hits = {ttl: sum(g <= ttl for g in gaps) for ttl in offered_ttls}
```

The difference between the durations is the ceiling of the longer-TTL lever on his real traffic, the most that switching could gain.